**`api` scope and Webhook: Create and Delete for GitLab automatic sync**

The `api` scope on a legacy GitLab token lets Claude create the webhook for automatic sync of an organization plugin marketplace on claude.ai, in addition to syncing it. A fine-grained token gets the same ability by adding **Webhook: Create and Delete** to its read permissions. Either style needs the Maintainer role. A token that can't create webhooks still allows automatic sync, which begins once the marketplace's webhook has been added in GitLab. GitLab configurations, which hold the token, are in public beta.